**"Untested: not registered"**

A connector carries this status when it could not be tried on real records, for instance because no instance exists yet, access is still ungranted, or the exercise is only a test. Claude puts the label in its reply and on the credential record, and registration waits until real records have been shown back and confirmed. Once that happens, the entry describes in concrete terms the connector's reach, its limits, its refresh method and the skills it unblocks. The principle, "No real records, no registration," governs Steps 10 and 11 of `custom-connector` in Anthropic's Claude for Manufacturing plugin.